Small business owners who want training on Claude have three routes from Anthropic. The AI Fluency course is free. Virtual webinars are led by partners, and earlier sessions featured Atlassian, Alignable, TikTok, Clay and Xero. For hands-on practice in person, Anthropic has held sessions in Raleigh, Tampa, Bentonville, Savannah and Memphis under the name Claude SMB Workshop.